A freelance copywriter keeps her client notes in one app and her drafts in another, and she has wondered whether there is a single place to see which apps can be hooked up to Claude without setting each one up by hand. Anthropic answered that on July 14, 2025, when it introduced a new directory of tools that connect to Claude. The directory is a catalog of connectors, the links that let Claude reach an outside app or service. Users can explore the listed tools and try one with a single click. To use it, she opens claude.ai/directory, finds the tool she works in, and clicks "Connect" to authenticate, or "Install" if the tool is a desktop extension.